Some Zoom workspace lookups are missing from the API list of `workspace:read`. These include fetching a single workspace, its QR code, one workspace asset or all workspace assets, a user's workspace reservations, and the Workspace Calendar Free/Busy Event, along with listing released workspaces by timeout and listing workspace reservation questionnaires. In the classic OAuth scopes reference of the Zoom plugin for Claude (anthropics/knowledge-work-plugins), those eight belong to the account-level scope with 14 APIs in total, `workspace:read:admin`.